A model reply may contain no usable code, so a program should test the extracted value before executing it. This Python prints the prose first, then either runs the matplotlib code or reports that none was found:

```python
matplotlib_code, non_code_response = extract_code_and_response(generated_response)
print(non_code_response)
if matplotlib_code:
    exec(matplotlib_code)
else:
    print("No matplotlib code found in the response.")
```

The helper `extract_code_and_response` splits `generated_response`, the Claude Opus 5.5 reply, at its `<code>` tags and gives `None` when a tag is missing. The guard comes from the Claude Cookbook recipe "Using Haiku as a sub-agent", published March 13, 2024, where `exec` is a demo shortcut and a sandbox is advised for production.